`client.models.retrieve("claude-opus-4-8")` asks the Claude Models API, through the Anthropic Python SDK, for the record of Claude Opus 4.8. Two integer attributes on the returned object give the token limits. `max_input_tokens` holds the context window, reported as 1000000 for this model. `max_tokens` holds the maximum output tokens, reported as 128000.

```python
m = client.models.retrieve("claude-opus-4-8")
m.max_input_tokens   # 1000000, context window
m.max_tokens         # 128000, max output tokens
```